**Q: Am I right that /demand-draft leaves placeholders for legal authority instead of making up cites?**

Yes. The /demand-draft skill in the litigation-legal plugin of Anthropic's claude-for-legal repository tells Claude to put a `[CITE: statute/section/case]` placeholder wherever legal authority goes, and it says "Do not invent citations." If you supplied authorities in the intake, the record that the letter is drafted from, the skill says to use them faithfully. A parallel rule covers facts. Every factual assertion in the demand letter must map to a document, a date or a witness, and any claim that can't be verified yet is marked `[VERIFY: specific claim]` in the draft.